**Does pinning a plugin freeze it completely?**

*I pinned our plugin with the Claude Enterprise Plugins API, so nothing new can reach members until I promote it, right?*

That holds for your own uploads only. Pinning means setting `served_version_id` so members stay on one version, and afterward each version you upload is stored without being served. The pin always holds those uploads back.

A version that an administrator saves in claude.ai is a different case: the pin does not always hold it back, so such a version can become the served one. Don't design a release process on the assumption that the pin blocks both paths. A pipeline should resend its intended `served_version_id` on every run, using an ID it recorded itself.